On some Wayland sessions the system reports no idle time, so Claude Desktop on 3P (third-party deployments) never restarts for an administrator-installed update unless an hour count is given. Macs without an hour count add a wait of up to 72 hours while the keychain is locked. On any device, hours spent asleep or with the app closed are not counted, and a task in progress on the device holds the restart back. The key to give a number from 1 to 72 is `installedUpdateEnforcementHours`, effective while `disableAutoUpdates` and the `installedUpdateEnforcementEnabled` restart are on.